`amazon-ads-account-audit` is one of the 12 skills in Amazon Ads Optimizer – Automations.app, a plugin in the Claude marketplace. According to the plugin's listing, the skill reviews an export of an Amazon Ads account. Its aim is to identify measurable opportunities, and it looks for them in four areas: campaign types, budgets, targeting and retail readiness.